**Avoiding a reported macOS regex memory leak**

A memory leak was reported in macOS's regex library on files that aren't valid UTF-8. Claude Code 2.1.314 steers around it with a locale change on macOS: the C locale is now used for one git subcommand in most of the commands that Claude runs. The subcommand affected is:

```
git grep
```